**`chan_` and `claude_proj_` project IDs as request input**

`chan_` and `claude_proj_` are the two project ID forms in the Compliance API for Claude Enterprise organizations. A `chan_` ID names a project in claude.ai's new projects experience, where a project is one ongoing conversation coordinated by Claude. A `claude_proj_` ID names a classic project, which bundles chats. Among the chat, file, and project endpoints, every one that reads a project by ID accepts both forms.